**Relativity plugin: user and group tools**

The Relativity plugin for Claude includes six tools for RelativityOne users and groups:

```
relone_list_users
relone_list_groups
relone_add_user_to_group
relone_remove_user_from_group
relone_list_user_groups
relone_list_group_users
```

Four of the names are list tools, while the other two are named for adding a user to a group and removing a user from one. Governing access in RelativityOne is among the uses given in the plugin's Claude marketplace listing.